Years into contributing to the Model Context Protocol, Oskar hears that finalized proposals now need executable tests. His own proposal was finalized before that rule existed and has none, and he fears he owes the project a batch of work.

He owes nothing. SEP-2484, the Process proposal created 2026-03-27 and now Final, added a conformance test requirement to the `Accepted → Final` transition for Standards Track SEPs that change observable protocol behavior. It is not retroactive. SEPs that reached `Final` before it took effect are not required to add conformance tests.

If Oskar wants to add coverage anyway, contributions are welcome in the MCP conformance repository, where scenarios are written in TypeScript. Scenario contributions that cover existing specification behavior and are not tied to a new SEP do not have to carry a traceability file.